**Q: I've built several Claude Code group configurations on our Enterprise plan and I'm nervous about overlaps. Can I preview what a particular person would end up with?**

Use **Check effective settings**, at the bottom of the **Organization settings > Claude Code > Managed settings** page on claude.ai. Search for a member there to see which configuration they would receive.

Test three kinds of people: a member from each group, a member of several groups, and a member who matches no group configuration. The multi-group member tests your ranking, since only the highest-ranked configuration is delivered. The unmatched member tests the catch-all, labeled **Everyone else**. Organizations with HIPAA enabled can't use group configurations yet.